Devon wrote a deployment script that checks whether his company's trace collector accepts data from the Claude API. The script treats HTTP 200 as a pass, and it reported success on a day when the collector was rejecting everything.

The mistake lies in how the script reads the Claude API's test endpoint for telemetry destinations, the OpenTelemetry destinations registered for an organization:

```
POST /v1/organizations/telemetry_destinations/{destination_id}/test
```

This endpoint responds with 200 whether or not the destination answered the test span with a 2xx status. The status code therefore cannot show whether the collector accepted the span. The outcome is in the response's `result`, a `TelemetryDestinationTestResult`. Its type is either `success` or `failure`, and a `failure` carries the reason in `error`. Devon's script should check the type of `result`, fail the step on `failure`, and print `error` to show why.